**Embarrassing one: I ran setup for our MCP tunnel in Claude Enterprise with a typo in the domain. A teammate says whatever setup saves is permanent. Am I stuck with it?**

Your teammate is mistaken. When setup for an MCP tunnel in Claude Enterprise stores the wrong domain, that stored value can be corrected. The same holds if the mistake was in an ID.

Here, setup means the `setup` component of the tunnel stack, the software you deploy in your own network. Anthropic has a dedicated reference titled "Wrong domain or ID" for correcting the value that setup stored, so follow its procedure for your typo. It is separate from the "Setup repairs" reference, which covers running setup again and revoking an unused certificate authority.